Do you need to open the Claude Console and make a tunnel before installing MCP tunnels on Kubernetes? That depends on the authentication path for this Claude Platform research preview. With manual provisioning the answer is yes, and you must also collect the tunnel token and tunnel domain. With programmatic access it is optional, since the Helm chart can create one while it installs. To reuse a Console tunnel on the programmatic path, record its ID and put it in `values.yaml`; leaving the value as `""` asks for a new one. The key is `tunnel.id`.

```yaml
tunnel:
  id: "tnl_..."
```